**Q: I've wired up plenty of OAuth integrations, and now I'm storing a Slack MCP credential in a Claude Managed Agents vault from Go. Where do the refresh token, token endpoint and scopes go?**

They go in the `Refresh` field of `anthropic.BetaManagedAgentsMCPOAuthCreateParams`, the struct for an MCP OAuth credential stored in a vault through the SDK's beta API. Its type is `anthropic.BetaManagedAgentsMCPOAuthRefreshParams`:

```go
Refresh: anthropic.BetaManagedAgentsMCPOAuthRefreshParams{
    TokenEndpoint: "https://slack.com/api/oauth.v2.access",
    ClientID:      "1234567890.0987654321",
    Scope:         anthropic.String("channels:read chat:write"),
    RefreshToken:  "xoxe-1-...",
    TokenEndpointAuth: anthropic.BetaManagedAgentsMCPOAuthRefreshParamsTokenEndpointAuthUnion{
        OfClientSecretPost: &anthropic.BetaManagedAgentsTokenEndpointAuthPostParam{
            ClientSecret: "abc123...",
        },
    },
},
```

Watch the types. `TokenEndpoint`, `ClientID` and `RefreshToken` are plain strings, while `Scope` needs `anthropic.String(...)`, and the example puts two scopes in one string separated by a space. `TokenEndpointAuth` is a union that says how the client authenticates at the token endpoint.